The condense_part prompt, which the Clinical Trial Forecast skill in Anthropic's anthropics/life-sciences repository uses to shorten one part of a forecast report, restricts what the condensing agent may do. It tells the agent: "You have NO tools and must not add facts or change any number, parameter name, citation or figure reference you keep." Material can be cut, but the numbers and references that stay in the text must be left as they were.